A routing-accuracy eval checks whether the right subagent got picked for a request. The Baseline step of the single-agent-loop-kit skill says to leave such an eval as it is for as long as the system has a router, but not to use it when comparing designs. The reason given is that a single agent loop has no route to grade, so the measure has nothing to score once the router is gone.